**Inheriting a session and picking an answering strategy**

A service may be handed a Claude Managed Agents (beta) session without knowing which options were chosen at creation. The choice matters: when the agent runs tool calls from scripts while it keeps working, the client must act on each call's own event and not wait for `session.status_idle`. The session response supplies the answer in its `async_tools` field (Java and PHP: `asyncTools`; C# and Go: `AsyncTools`). This Python request creates a session whose field has the type `enabled`:

```python
session = client.beta.sessions.create(
    agent=agent.id,
    environment_id=environment.id,
    async_tools={"type": "enabled"},
)
```